**What Website SEO Audit does**

Website SEO Audit, a Claude marketplace plugin made by Pagespool, is meant to show users what keeps their website from showing up well on Google. Its listing describes three things that Claude does with the plugin. Claude checks the site page by page, tells the user the one thing to fix first, and writes new titles and descriptions that the user can paste in.